**File verdicts in Inference hooks time out at 5 seconds like prompts do, right?**

The default is different. **File verdict timeout (ms)** defaults to 10,000ms, which is also the top of its 1 to 10,000ms range; 5,000ms is the default for prompts. The file budget covers the entire exchange, including sending the file frame to your AI security server, and a slower verdict counts as an unreachable server.

The field sits under **Check files** (beta, Claude Enterprise), and you can set it even while that switch is off. Click **Save changes** or press Enter to store a new value, or click **Discard** to drop the edit. A saved change takes about a minute to reach every Anthropic server.